**Before I rename the custom `wait` tool that I defined in a `tool_addition` block, are there side effects?**

Yes, because the fix edits a `system` message. In the Claude Messages API, a custom tool named `wait` defined that way replaces the wait tool used by async tools, and the repair is to rename the tool or, if Claude never called it, remove the block.

If you have already sent that `system` message, the edit invalidates the prompt cache from that point on. It can also fail the prefix check for thinking blocks that come later in the conversation.

Message threads add one more step: after making the edit, replay the conversation in a new create request.